Gallery owners using an art-sales app want to see a price change before their agent applies it. The developer's first version changed the price immediately and then displayed an Undo button.

Claude Managed Agents (beta) supports the right order. When a custom tool call arrives with `evaluated_permission` set to `ask`, the application must not run it yet. It approves or denies the call first by sending a `user.tool_confirmation` event whose `tool_use_id` is the call's event ID. In the Python SDK:

```python
client.beta.sessions.events.send(
    "sesn_011CZkZAtmR3yMPDzynEDxu7",
    events=[
        {
            "type": "user.tool_confirmation",
            "tool_use_id": "sevt_011CZkZbMpR8aS3Wtv5Yq2Ln",
            "result": "allow",
        },
    ],
)
```

Only after approving does the app change the price and send the tool result. If the owner declines, the app sets `result` to `"deny"`, can explain why in `deny_message`, and leaves the price alone. A call evaluates to `ask` under an `always_ask` policy, or under `auto` when the server reaches no determination.